`settings-lax.json`, `settings-strict.json` and `settings-bash-sandbox.json` are the three example Claude Code configurations compared in the README of the `examples/settings` folder in the anthropics/claude-code repository. The comparison table has one column for each file and one row for each restriction, such as blocking plugin marketplaces or requiring approval for the Bash tool. The README warns that these examples are community-maintained and may be unsupported or incorrect.